A car rental company deploys everything with plain `kubectl apply`, and its team issued the certificate for the claude.ai link to its fleet server by hand. A new engineer searches the namespace for whatever refreshes that certificate and finds nothing.

Nothing is missing. `kubectl apply` and Kustomize deployments of a Claude Enterprise MCP tunnel need the "Your own server certificate" option, set with `serverCertSecret: tunnel-tls` under `certificates` in `values.yaml`. With it, the deployment includes neither the setup component nor a renewal job.

Renewal of the proxy's server certificate falls to the team, and it has to happen before the certificate expires. That is the trade-off of this option: the key of the certificate authority (CA) stays out of the deployment, while you create a dedicated CA, issue the certificate, and renew it yourself.